Developers who know `inference_geo: "us"` from the Claude API can get the same US-only inference in Claude in Microsoft Foundry. There the choice is made through the deployment type, and it is open to deployments hosted on Azure. The cost matches as well, at 1.1 times standard pricing. The deployment type to select is called US Data Zone Standard, and inference for such a deployment stays inside the United States.